To find out which external integrations are present in their environment, for example a launch tracker or a document management system, a user of the Product Counsel plugin (`product-legal`, in anthropics/claude-for-legal) adds the `--check-integrations` flag to the cold-start interview command. The answer matters because features without a matching MCP server fall back to file upload and manual workflows. The full invocation is:

```
/product-legal:cold-start-interview --check-integrations
```